Google Cloud session control, found in the Google Admin console under **Security > Google Cloud session control**, affects in-app Google sign-in in Claude Desktop on 3P. That sign-in stores a refresh token that is subject to the policy. If a Google Workspace or Cloud Identity organization enforces a Google Cloud session length of a few hours or less, users are prompted to sign in again each time the token expires. Under a short policy, mark the OAuth client as a trusted app exempt from reauthentication, or use a service-account key, Workforce Identity sign-in or the gateway provider.